Customers of a spreadsheet add-in pick their Claude model from a dropdown, and the developer needs to know which entries can show formula explanations as they are written. Messages API streaming, which sends a response incrementally as server-sent events when `"stream": true` is set, supports these models:

- Fable: `claude-fable-5-2`, `claude-fable-5-1`, `claude-fable-5`
- Mythos: `claude-mythos-5-2`, `claude-mythos-5-1`, `claude-mythos-5`, `claude-mythos-preview`
- Opus: `claude-opus-5-6`, `claude-opus-5-5`, `claude-opus-5`, `claude-opus-4-8`, `claude-opus-4-7`, `claude-opus-4-6`, `claude-opus-4-5-20251101`
- Sonnet: `claude-sonnet-5-6`, `claude-sonnet-5-5`, `claude-sonnet-5`, `claude-sonnet-4-6`
- Haiku: `claude-haiku-5-5`, `claude-haiku-4-5-20251001`

If every dropdown entry comes from this list, the add-in can stream whichever model the customer selects. Two of the IDs, `claude-opus-4-5-20251101` and `claude-haiku-4-5-20251001`, include a date suffix, so the developer should copy those in full when filling the dropdown.